**Q: If an MCP client registers a webhook for events and then dies, doesn't that subscription sit on the server forever?**

Normally it doesn't. In webhook mode of the MCP Events extension proposal (SEP-3415, created 2026-10-05), a client registers an `https` callback URL with `events/subscribe`, and the server delivers events under a TTL (time to live) that the client refreshes. A crashed client stops refreshing, so its orphaned subscription is cleaned up when the TTL expires. That is why the server needs no way to list subscriptions.

No-expiry subscriptions are the exception, since they have no TTL to run out. Cleaning them up falls to the server that granted them, through failure-based collection. A server accepts that responsibility when it grants such a subscription.